An engineer moving a code-review bot to Claude Opus 5.5 on the Claude API spends an afternoon hunting for the switch that lets the model reuse its reasoning from previous turns. The bot has one path through the Messages API and another through Managed Agents, and he expects to configure both.

He has nothing to enable. Preserved thinking, which determines which thinking blocks from earlier turns the model can use, is always on for supporting models such as Claude Opus 5.5. That holds for the Messages API and for Managed Agents alike.

His effort belongs in how the bot's code handles history. It should send assistant turns back exactly as the API returned them and only add to the conversation. A thinking block is tied to the `system` prompt, the `tools`, and every earlier message, and changing any of these can produce a 400 error.